**How do I get access to the self-hosted version of Claude Managed Agents? I can't find a signup button.**

Access to self-hosted Claude Managed Agents is granted by request. Contact your Anthropic account team and ask for it.

Before you do, check whether you are already covered. If you belong to a Claude Console organization that has been given access, sign in to the Claude Console at https://platform.claude.com and switch to that organization. After switching, reload the self-hosted Claude Managed Agents page that you were trying to open.